`triggerCostBasis` is the TRES Finance mutation that starts or restarts the cost basis calculation, and it returns `success`. With `assetClassIds: null`, or with the argument omitted, it recalculates everything. With an array of asset class IDs, it recalculates only those assets. The tres-cost-basis skill in the TRES Finance plugin for Claude Code requires a cost basis strategy to be defined beforehand, and if none is set the user must choose one first.

```graphql
mutation TriggerCostBasis($assetClassIds: [Int]) {
  triggerCostBasis(assetClassIds: $assetClassIds) {
    success
  }
}
```